A marketing analyst, Noor, has a campaign dashboard that she made in Claude Cowork in July 2026. It still opens and runs, but when she wants to adjust a heading she finds no way to change it directly, and she suspects a permissions problem.

The date explains it. Artifacts, which are the dashboards, documents, and tools that Claude makes, have a special status if they were made in Claude Cowork before August 19, 2026. These are called live artifacts. They keep working, but they can't be edited in place, and Noor's July dashboard falls in that group.

She can go on using the dashboard as it is. The help article "Use live artifacts in Claude Cowork" explains more about them. Live artifacts are a different category from legacy artifacts, the term for artifacts made in a chat before September 16, 2026.